Merge-queue trouble can appear as a growing backlog, as slowness, as missing merges or as one looping pull request. Concretely: PRs sit stuck and depth climbs; the queue advances but waits are long while throughput stays "normal-ish"; the queue is empty yet the target branch receives no merges; or one PR gets evicted and re-queued again and again. These four presentations make up the Symptoms list in the fictional merge-queue triage reference that Anthropic includes as a worked example in its On-Call Kit, anthropics/oncall-kit.